Before planning her team's automations, a platform lead at a game studio needs to know which kinds of GitHub activity can start Claude working, and whether a run can be started by hand.

The custom automations documentation for Claude Code Action lists these supported GitHub events:

- `pull_request` or `pull_request_target`, when PRs are opened or synchronized
- `issue_comment`, when comments are created on issues or PRs
- `pull_request_comment`, when comments are made on PR diffs
- `issues`, when issues are opened or assigned
- `pull_request_review`, when PR reviews are submitted
- `pull_request_review_comment`, when comments are made on PR reviews
- `repository_dispatch`, for custom events triggered via API

Her question about starting a run by hand concerns `workflow_dispatch`, the event for manual workflow triggers. The same list includes it but marks it "coming soon".